**Checking an EFS bucket setup from the Claude Console**

To learn what still needs fixing in an Amazon S3 setup for Enterprise Frontier Safeguards (EFS) customer-owned storage, a beta feature that holds Sealed Safety Data in your cloud account, have Anthropic inspect three things: your bucket, the bucket's key, and the roles for Sealed Safety Data. The button that starts this check is **Test setup**, in the Claude Console's **Connect storage** dialog. It follows the **Create in AWS** step, in which you build the resources with **Your own tooling**, **Terraform**, or **CloudFormation**. Anyone who has already run that step's file can go straight to the test.